A systems accountant at a logistics firm has traced a posting problem back to the setup of the books. Something in how a type of transaction is linked to its posting looks wrong, and he wants help fixing that one issue.

The Arfiti plugin, which puts the Arfiti finance system inside Claude, includes `arfiti-configuration` for cases like his. The skill resolves one accounting-configuration problem in Arfiti through the MCP tools. The areas its listing names include accounts, posting profiles, transaction-type posting links, fiscal periods, payment terms and tax codes. His issue falls under transaction-type posting links. If a colleague later raised a problem with a fiscal period or a payment term, the same skill would apply, with that problem handled as its own task, since the skill takes one configuration problem at a time.